**Changing, reading or removing one skill in Zoom Contact Center**

To update an existing skill in Zoom Contact Center, an integration sends PATCH to the skill's own path, an operation that the Zoom API names `skillNameUpdate`. Reading that skill uses GET (`getSkill`) and deleting it uses DELETE (`skillDelete`), both on the same path:

```
PATCH /contact_center/skills/{skillId}
```

Work on the whole set of skills happens one level up. Seeing all skills is a GET to `/contact_center/skills`, called `listSkills`, and adding a new one is a POST to that same path, called `skillCreate`.